A matter that has not gone through intake gets no briefing in the litigation-legal plugin of Anthropic's claude-for-legal repository. Intake, run with `/litigation-legal:matter-intake`, is where the conflicts check happens and the matter workspace is created, so users are sent there first. The test is whether the matter's slug appears in `_log.yaml`, the matter log; when it is absent, Claude is instructed to decline. This rule is the conflicts gate of the `matter-briefing` skill, which labels it unbypassable.